When file edits in Claude Code are handled by the Bash tool, the tool's result can carry a diff of whichever files the command changed. This addition shipped on September 11, 2026 as part of Claude Code 2.1.269. Anyone looking for the control behind these Bash edit diffs should look for the setting named `bashEditDiffEnabled`.